A legal operations specialist has just published a clause-checking skill and is drafting an email that tells everyone to close and reopen Word to get it. That step usually isn't needed.

Her firm runs Claude for M365 on a third-party platform, and skills arrive in the `skills` array from its bootstrap endpoint, the service the add-in calls for configuration. The add-in loads that array when the pane loads and at each scheduled bootstrap call before the response expires. It also calls the endpoint when a user does any of these:

- Selects New chat.
- Starts a chat's first message, either by typing or by selecting a suggested prompt.
- Opens a list of skills, by typing `/` at the start of a word in the chat input or by selecting + and then Skills.

Her email can ask colleagues to open the skills list. The load then runs in the background.